**Q: Our finance channel in Slack needs Claude Tag to use its own Datadog key, not the one the whole org uses. Is that possible?**

Yes. In Claude Tag, a single Slack workspace or channel can have its own credential for a service Claude already holds one for. Open that workspace's or channel's page in the Claude Tag admin settings and connect the service from there. In the **Connect new** list, the service appears with **Connect a different** *service* **credential** beneath its name.

What happens next depends on the starting point. If the channel already had a credential of its own for that service, the new one replaces it. If the channel was inheriting the service from its workspace or from **Slack** (every workspace and channel), Claude uses the new credential there instead of the inherited one.